**Q: I believe Zoom's `group:read:admin` lets me see a group's settings and admins too, beyond the member list. True?**

True. This classic OAuth scope, described as "View groups", is associated with eight read APIs in the Zoom plugin's classic scopes reference (anthropics/knowledge-work-plugins repository):

- List groups
- Get a group
- List group members
- List group admins
- List group channels
- Get a group's settings
- Get locked settings
- Get a group's webinar registration settings

Admins, channels, settings, locked settings and webinar registration settings are all readable under it. Every one of the eight is a list or get call, and none of the APIs that create, update or delete something is listed for `group:read:admin`.